**Style guide: writing `change.md` for a Claude eval variant**

Each non-baseline variant (`v1`, `v2`, ...) of an eval read by the claude-api skill's report builder should include a `change.md`. These conventions keep it useful.

**Open with a line that can stand alone.** The report uses the first non-heading line as the variant's one-line description. The directory must remain `v<N>`, so this line is where the human-readable name lives.

```markdown
# v3
Shorter system prompt with quote-lookup rule

Removed two paragraphs of tone guidance and added an instruction to call
get_quote before stating a price. Baseline traces showed prices given
without a lookup.
```

Here the description is "Shorter system prompt with quote-lookup rule", since `# v3` is a heading.

**State both the change and the reason.** The file supplies the rationale in the report's Harness Changes panel. A reader who sees a metric rise or fall uses it to link that movement to a cause.

**Leave the diffs to their own files.** Prose in `change.md` does not produce either diff view. The Harness Changes diff requires `change.patch`, a unified diff of the edited harness files cut against the real source paths. The cumulative vs-baseline diff requires snapshot pairs named `<name>.before.<ext>` and `<name>.<ext>`.

**Add `summary.json` only when you want structured fields.** It is optional and takes the keys `description`, `label`, `target` and `suspicious`. `target` accepts `"system_prompt"`, `"skill"`, `"tools"` or `"code"`; the edit above would use `"system_prompt"`. When the file is left out, the builder uses the first line of `change.md`.